**The Claude Code Analytics API shows `"amount": 113` for one developer's day. Did they really spend $113?**

No, that figure is $1.13. The Claude Code Analytics API expresses `estimated_cost.amount` in US cents, so divide by 100 before you display dollars.

```json
"estimated_cost": {
  "currency": "USD",
  "amount": 113
}
```

The neighboring `estimated_cost.currency` field holds the currency code and is always `USD`. It is easy to see `USD` and read the amount as whole dollars, which would overstate a dashboard a hundredfold.

The number is an estimate, so label it that way in reports. It also applies to one model: each entry in a record's `model_breakdown` array, which lists the Claude models used, has its own `estimated_cost`. Sum those entries to get a record's estimated total.